An equity research analyst has five years of reported results and a list of growth assumptions, and wonders what should go into the workbook first. The safe data entry process in the 3-statement-model skill, part of the model-builder plugin in Anthropic's anthropics/financial-services repository, answers with five steps for Claude:

1. Identify the exact cells designated for input, which are usually highlighted or labeled.
2. Enter historical data first, then verify that formulas calculate correctly for those periods.
3. Enter the assumption drivers that feed forecast calculations.
4. Review calculated outputs to confirm the formulas work as intended.
5. If a formula cell must be modified, document the original formula before changing it.

Under this order, the analyst's reported results go in and get checked before any growth assumption is entered.